**Q: I'm new to IP contracts. The review memo mentioned a "further assurances" clause. What is that?**

As the `ip-clause-review` skill in Anthropic's claude-for-legal `ip-legal` plugin describes it, a further assurances clause is the counterparty's agreement to sign whatever else is needed to perfect the IP assignment later. If an employee or consultant assigns work product to your company and more paperwork turns out to be required, this clause is their commitment to sign it. The skill lists further assurances among the five items in its assignment gap check, which Claude runs first on agreements such as employment, consulting, SOW and work-for-hire contracts. On the skill's severity scale, missing further assurances is an example of 🟠 High, meaning push strongly and escalate if the other side won't move.